A game studio's build engineer, Tomas, has no interest in what Claude Code asked for at the start. He wants his team's code to see what is left after every developer's personal add-ons have edited or dropped a step.

In Claude Code these add-ons are mods: plugins whose code receives events, such as the one fired before a tool runs, one mod after another. The managed setting that fits Tomas is `appendPlugins`. An organization's mod listed there runs after every user's mod:

```json
{ "appendPlugins": ["acme-guard@acme-tools"] }
```

The id is the plugin's name, `@`, and the marketplace's name, and the plugin must count as the organization's or Claude Code skips it. The position has a cost. An appended mod sees only the events that users' mods pass on, in the form they pass them. To see the original request, he would use `prependPlugins` instead.